**I maintain an open-source project. Surely Claude Code's auto mode already knows my repo is public?**

Not necessarily. The classifier that reviews tool calls in auto mode starts from the assumption that a repository is private, and it changes that view only when it has evidence the repo is public, such as the remote's host and name. You can settle the question yourself in either of two ways. One is to say the repository is public in your message to Claude. The other is to record it in the Repository visibility entry of `autoMode.environment`, for example in `~/.claude/settings.json`:

```json
{
  "autoMode": {
    "environment": [
      "$defaults",
      "Repository visibility: github.example.com/acme-corp/widgets is public"
    ]
  }
}
```

The `"$defaults"` string keeps the built-in entries alongside yours.